**What an agent sees when it runs a script**

Lena, a data analyst, has an old cleanup script that prints nothing whether it succeeds or fails. She always checked the result by opening the spreadsheet herself. After she bundled it into a skill, the agent ran it and had no output to act on.

With Agent Skills, a skill can ship executable scripts in its `scripts/` directory. An agent that runs one of them reads stdout (standard output) and stderr (standard error) to decide what to do next. A few design choices therefore make a script dramatically easier for an agent to use.

Lena can rework hers accordingly: take input through flags, environment variables or stdin, never through prompts; provide concise `--help` text; write errors that state what went wrong and what to try; and print structured data such as JSON to stdout while sending progress and warnings to stderr.